One workspace at a roadside-assistance company handles heavy Claude traffic, yet its token cost in the spending dashboard is zero. The developer suspects a bug in the join. The workspace's requests run under a Priority Tier commitment, and the data is behaving as designed.

In the beta Usage and Cost Analytics API, those requests show up on `GET /v1/organizations/analytics/usage` with `service_tier: "priority"`. On `GET /v1/organizations/analytics/cost` they contribute zero token cost, and the commitment fee is absent from the data. Falling back to the legacy `GET /v1/organizations/cost_report` doesn't fill the hole, because it leaves out Priority Tier costs too.

The developer adds `group_by[]=service_tier` to the usage query so that priority traffic is shown separately, and notes on the dashboard that billed amounts come from the invoice.